**Specification of the MCP OAuth Client Credentials extension**

The full technical specification for the OAuth Client Credentials extension of the Model Context Protocol (MCP) sets out the extension's normative requirements. It is kept in the `ext-auth` repository (github.com/modelcontextprotocol/ext-auth) at this path:

```
specification/stable/oauth-client-credentials/2026-07-28/oauth-client-credentials.mdx
```

The extension it defines, `io.modelcontextprotocol/oauth-client-credentials`, adds the OAuth 2.0 client credentials flow to MCP so that automated systems can connect to servers without interactive user authorization.